Priya maintains internal tooling at a logistics company. She has the identifier of one Claude chat and wants her script to pull back what was said in it, along with details about the files involved. She does not want every chat, only this one.

The Claude Compliance API has an endpoint for this, called "Get chat messages". It retrieves message history and file metadata for a specific chat. The method is GET, and the chat is chosen through the path:

```
GET /v1/compliance/apps/chats/{claude_chat_id}/messages
```

Priya's script replaces `{claude_chat_id}` with the identifier she holds. Because that value is part of the URL, each call is about one particular chat. The endpoint's description names file metadata alongside the message history, so a single request covers both the conversation's messages and the information describing its files.